**With standing consent granted, is my Claude agent told to spin up subagents even for "thanks, looks good"?**

No. In Anthropic's orchestration mode example for the Claude API, standing consent is wording in the orchestration tool's description. It tells the model to author and run a workflow, a fan-out to parallel subagents, for every substantive task without asking first. Two limits apply. The consent holds only while the mode is on; once it is off, the tool returns to per-request opt-in. It also covers substantive tasks, and the activation message `MODE_ENTER` names the exception: "Work solo only on conversational or trivial turns." A thank-you falls under that exception. The mode is announced through mid-conversation system messages, available only on supporting models and platforms.